A freelance developer wants her Claude Code cloud sessions cut off from the open internet, but she hesitates. She assumes Claude would then lose its connection to her GitHub repository and to the issue tracker she has connected as a tool.

She can set her cloud environment's **Network access** level to **None** and keep both. At every level (**None**, **Limited**, or **Full**), sessions reach GitHub through its separate proxy. MCP connectors that she enables in her own environments travel through Anthropic's servers. Neither path goes through the session's network allowlist, so the connector's host doesn't need an entry in **Allowed domains**.

The connector rule covers her own environments. In a shared environment set to **None**, or ever saved at **Limited** with **Allow package managers** cleared, sessions can start without connectors whose hosts aren't listed. To limit which tools Claude can reach, she turns off connectors she doesn't need.